**Matching a Claude Code hook to the moment it should run**

A hook that seems dead in Claude Code may be attached to a different moment than the one you are testing. Decide when the hook needs to act, then confirm the event key in its configuration. Acting ahead of tool execution calls for `PreToolUse`. Acting once the tool has already run calls for `PostToolUse`. For the point just before Claude Code asks the user for permission, the event is `PermissionRequest`.